Spelling out each field is what gives Claude something to populate when the Claude API is asked for JSON that follows a schema. If a survey result has a rating, a comment and a follow-up flag, all three belong in the object's definition by name. An open-ended container fails at this because it declares none of its keys. For structured outputs, those containers are map, dictionary, and record types, and an object with all keys listed should take their place.